# Decision guide: model, tool version and zoom for Claude computer use

The computer use tool lets Claude operate a desktop from screenshots. The Claude API offers the `computer_toolset_20260801` toolset and two earlier beta versions, `computer_20251124` and `computer_20250124`.

**Must you migrate now?** Not if you stay on a model listed for your version, where the integration runs without changes. You must upgrade first if your next model accepts the toolset but not your version, as Claude Opus 5.6 does. Make all the migration changes together.

**Which model, if you stay on `computer_20251124`?** Click precision differs:

| Model | Clicking behavior |
| --- | --- |
| Claude Sonnet 4.6 | More mechanically precise than Claude Opus 4.6, and more robust under heavy downscaling |
| Claude Opus 4.7 | Roughly comparable to Claude Sonnet 4.6, with a higher resolution limit that reduces the downscaling needed |

**Beta client or standard client?** The toolset is sent with no beta header. On migration, `anthropic-beta: computer-use-2025-11-24` (or `computer-use-2025-01-24`) goes away, and SDK calls to the Messages API move from the beta namespace to the standard client. Remove `betas`, which is spelled `Betas` in C# and Go, `.addBeta()` in Java and `.add_beta()` in Rust.

**Zoom on or off?** The `zoom` member tool lets Claude inspect a region at full resolution. It is on by default in the toolset, while the earlier `enable_zoom` option defaulted to `false`.

- Implement it and leave out `configs` if clicks reach the right area but miss. That symptom usually comes from tiny targets, detail lost when downscaling a 4K+ source, or a distorted aspect ratio. Cropping, capturing at lower DPI and preserving the aspect ratio also help.
- Turn it off if your environment has no zoom implementation: `{"type": "computer_toolset_20260801", "configs": {"zoom": {"enabled": false}}}`.